Work on a React Native app that embeds Zoom meetings can raise questions that neighboring skills address. For auth flow and token management there is `zoom-oauth`, for cross-product architecture decisions there is `zoom-general`, and the parent Meeting SDK hub is `zoom-meeting-sdk`. These three make up the related-skills list of `zoom-meeting-sdk-react-native`, which belongs to the partner-built Zoom plugin for Claude in the GitHub repository anthropics/knowledge-work-plugins.